**Bounds on `limit` for each plugin resource**

In the Claude Enterprise Plugins API, the `limit` parameter caps the rows in one page of a list. It defaults to 20 and cannot go below 1. The maximum depends on the resource being listed:

| List | Maximum `limit` |
| --- | --- |
| Plugins | 100 |
| Installation settings | 100 |
| Shares | 100 |
| Plugin versions | 1,000 |
| Marketplaces | 1,000 |

All five kinds of list put the newest rows first.